**Claude Opus 4.8 compared with Claude Opus 4.7**

For Claude Opus 4.8, the gain over Claude Opus 4.7 in Anthropic's upgrade measurements was a 14% lower cost per solved task, with the same share of tasks solved. Both models ran once, at their shipped defaults, between August 17 and 19, 2026, on a 478-problem subset of the SWE-bench Pro coding benchmark. Costs reflect how a Claude Platform customer is billed. Scores from this subset are not comparable to the benchmark's public leaderboard.